**Q: I corrected Claude in a Slack thread yesterday and it fixed the mistake. Today it made the same mistake in my teammate's thread. Doesn't a correction carry over?**

Not by itself. When you correct Claude Tag in a Slack thread, you fix that thread only. To make the fix last, follow the correction with a request to update the channel's memory:

```text
@Claude update your memory for this channel so this doesn't happen again.
```

With that message, Claude saves the correction and applies it in everyone's future threads in the channel, including your teammate's. To see what it kept, ask `@Claude what do you remember about this channel?`